The `export-credentials` subcommand of `aws configure`, in AWS CLI version 2, copies a profile's credentials into the current shell:

```bash
eval "$(aws configure export-credentials --profile my-profile --format env)"
```

Substitute your profile's name for `my-profile`. It is meant for an SDK client of Claude Managed Agents on Amazon Bedrock (beta) that still can't get the IAM role's credentials after an upgrade to the latest SDK. Inside that shell, the loaded values override `AWS_PROFILE`. After they expire, repeat the command and restart the program.